To tidy the session list, a product manager at a tabletop-miniatures shop archived last season's catalog-writing sessions. The deployment, self-hosted Claude Managed Agents on Docker Compose, is on an older release after a rollback, and the next upgrade is booked for tonight. Some product descriptions exist only in those sessions' files.

They need copying today. An upgrade after a rollback deletes the volumes, meaning the on-disk file storage, of three kinds of session:

- sessions that were archived
- sessions that were deleted
- sessions that were lost in a database restore

Having `CMA_SANDBOX_WORKSPACE_KEEP=0` in `.env` gives no protection. That setting turns off idle cleanup, the deletion of `/workspace` files after a set idle time, and the upgrade deletes these volumes even with it off. The team should identify the sessions in those groups, copy their volumes, and then upgrade.